A Claude Code user on the Pro plan who wants a script to coordinate many subagents (workers that Claude spawns) first opens the settings with this command:

```text
/config
```

The row to turn on is named Dynamic workflows, after the feature it controls. Pro is one of several ways to get dynamic workflows: all paid plans offer them, as do Anthropic API access, Microsoft Foundry, Amazon Bedrock and Google Cloud's Agent Platform.